**How to run a modernization with the Code Modernization plugin**

These steps describe the order of events when a developer uses Code Modernization, a Claude marketplace plugin for legacy codebases.

**Step 1: Start the plugin.** The entry point is a single command:

```
/modernize
```

**Step 2: Review what comes back.** After `/modernize` is run, the plugin supplies an assessment, an interactive map and the business rules that it mined from the code. It also supplies a plan.

**Step 3: Approve the plan.** The plan is the user's to approve, and the change to the codebase comes after that approval.

**Step 4: Let the plugin make the change.** With the plan approved, Code Modernization performs an upgrade, a rewrite or a rebuild.

**Step 5: Look at the proof.** The plugin's listing states that the upgrade, rewrite or rebuild is accompanied by independent proof that the new code behaves like the old code.

Several other features are part of the plugin. Security hardening is included, as are a one-page report and specialist agents. A live progress pane is available too, with two conditions attached: the pane is optional, and it is in early access. A developer who runs `/modernize` can therefore choose whether to use the pane, and should treat it as an early access feature.